**I'm a Claude Tag admin, not an Owner. I deleted a bundle last week with no trouble, but I can't delete this other one. Why the difference?**

Check whether a channel rule names the second bundle. Either an Owner or a Claude Tag admin can delete a Claude Tag bundle, the set of credentials that Claude uses where the bundle applies. The exception is a bundle that a channel rule names, which only an Owner can delete. In that case, ask an Owner of your Claude organization to open the bundle's page and choose **Delete bundle** from its menu. Mention that if it's the rule's only bundle, the rule's environment goes too.